**Q: I'm adding webinar support to my Zoom RTMS handler. Since meetings send `meeting_uuid`, webinars send `webinar_uuid`, yes?**

No. According to the Zoom plugin for Claude, webinar payloads in RTMS, Zoom's media streaming over WebSockets, use `meeting_uuid`, not `webinar_uuid`. It is the same field that meetings use, so code that reads the ID for meetings reads it for webinars too. The product that differs is Video SDK: its `session.rtms_started` payload uses `session_id` instead of `meeting_uuid`, alongside `rtms_stream_id`, `server_urls` and `signature`. The plugin's Video SDK example has this `object` inside the payload:

```json
{
  "session_id": "SessionABC...",
  "rtms_stream_id": "stream123==",
  "server_urls": "wss://rtms-sjc1.zoom.us/...",
  "signature": "pre_computed_signature"
}
```